A school bursar has been asking Claude for budget tables, copying them into a spreadsheet by hand, and then typing the totals as formulas himself. It takes him an hour each term.

He can skip the copying. In the unified Claude experience, which puts chat and Claude Cowork in a single conversation, Claude creates files to download, including spreadsheets with working formulas, documents, and presentations that open in PowerPoint. He describes the spreadsheet he wants, and the file appears alongside the conversation. From there he downloads it, or asks Claude for changes.

The same route serves the governors' meeting. A request such as "Turn this analysis into a 10-slide PowerPoint deck I can present on Monday" makes Claude build the slides from his analysis and give him a file to open in PowerPoint.